**Four ways to set the `thinking` field, and what Claude Sonnet 5 does with each**

The `thinking` field of a Claude API request controls whether the model reasons before it answers. Claude Sonnet 5 treats it differently from Claude Sonnet 4.6.

| Request | Claude Sonnet 4.6 | Claude Sonnet 5 |
|---|---|---|
| No `thinking` field | No thinking | Adaptive thinking |
| `thinking: {type: "enabled", budget_tokens: N}` | Deprecated | Not supported; 400 error |

A third option, `thinking: {type: "disabled"}`, turns thinking off entirely on Claude Sonnet 5. The fourth leaves the field out and steers thinking through the prompt.

**Omitted.** Leaving the field out now means adaptive thinking is active. Thinking and response text share one hard ceiling, `max_tokens`, so a workload that never thought on Claude Sonnet 4.6 needs that number reviewed.

**Enabled with a budget.** This is manual extended thinking, and it has been removed. Its replacement is adaptive thinking governed by the effort parameter, which trades capability against speed and cost.

**Disabled.** Before sending it, a team that ran Claude Sonnet 4.6 without thinking should try Claude Sonnet 5 with thinking on at a lower effort level.

**Omitted, but steered.** When Claude Sonnet 5 emits thinking blocks more often than wanted, as can happen with large or complex system prompts, a prompt instruction adjusts the triggering without switching thinking off:

```text
Thinking adds latency and should only be used when it will meaningfully improve answer quality, typically for problems that require multistep reasoning. When in doubt, respond directly.
```

Measure performance before and after adding it.